**My Kubernetes test load failed. Can I rerun `pg_restore` on the same database?**

*I was checking a self-hosted Claude Managed Agents backup on Kubernetes and the load into the `_restored` database stopped with an error. I think I know the cause. Do I just run the load again?*

Start from a fresh database. Fix whatever caused the error, then drop the second database:

```sql
DROP DATABASE <database>_restored;
```

Repeat both earlier steps after that: create the database again with `CREATE DATABASE <database>_restored OWNER <role>;`, and load the backup into it with `age` and `pg_restore`. The `<database>` and `<role>` values come from your connection string.

The same `DROP DATABASE` statement is the final cleanup. When the test is finished, run it as the database administrator to remove the second database.